Ibrahim notices that Claude seems to have different network reach when it works in his analytics channel than in a neighboring one, and he wants to control that for his own channel.

In Claude Tag, which is Claude working in a team's Slack channels, the relevant control is `Environment`. It is on the Advanced tab of a scope's admin page, where a scope is the Slack root, a workspace or a channel. The setting selects the cloud environment in which that scope's sessions run, and the environment determines their level of network access.

The administrator opens the analytics channel's page and chooses an environment there. When sibling channels behave differently, the workspace's page and the Slack page are worth checking too, because a scope without its own `Environment` can still run sessions on one set at those higher levels.